**Briefing: scope, analysis commands and connections of the Product Management plugin**

*What it is.* Product Management appears as a plugin in the Claude marketplace on claude.com. Its listing describes it as covering the whole workflow of a product manager. That scope takes in feature spec writing, roadmap management, stakeholder communication, user research synthesis, competitor analysis, and the tracking of product metrics.

*Looking outward at competitors.* Competitor analysis is served by the slash command `/competitive-brief`. Running it creates a competitive analysis brief.

*Looking inward at the product.* Metrics tracking has a matching command in `/metrics-review`, which is used to review product metrics. Between them, these two commands address the last two activities in the plugin's stated scope, one concerned with other companies' offerings and the other with a product's own measurements.

*What to connect.* The listing advises connecting outside tools via MCP, the Model Context Protocol through which Claude reaches other systems, and says that doing so gives "the richest experience." It names six categories of tool:

- a project tracker
- chat
- a knowledge base
- design tools
- analytics
- user feedback platforms

These connections are presented as a recommendation for getting the most from the plugin.

*In short.* A team evaluating the plugin for analysis work should know two command names, `/competitive-brief` for competitors and `/metrics-review` for product metrics, and should expect the suggestion to link its tracker, chat, knowledge base, design, analytics and feedback tools through MCP.